**All the agents in my multiagent session share a sandbox, so they share MCP servers too, right?**

They don't. In a Claude Managed Agents (beta) multiagent session, the sandbox and filesystem are common to all agents, but MCP servers are scoped to the agent. Every agent definition declares its own servers and tools. If a researcher subagent declares a GitHub MCP server and the lead agent doesn't, the lead has no access to that server.

Inline agents work differently. These are unsaved agents that the lead, or a workflow, defines when handing out work. Having no agent definition of their own, they use the MCP servers and tools of the agent that the session runs. In the example above, an inline agent would get the lead's servers and not the researcher's GitHub server.